# Worked example: reading `ssh -G` output for Claude Desktop's allowlist

An administrator is collecting jump hosts (bastions) for `sshHostAllowlist`, the list of hosts that Claude Desktop allows for SSH remote sessions. Claude Desktop 3.1623.0 or later checks jump hosts against it. She opens a terminal on users' devices and runs `ssh -G` against three targets.

**`ssh -G build01`** includes this line:

```text
proxyjump gw1:2222,gw2
```

She runs `ssh -G gw1`, without the port, and `ssh -G gw2`, noting each printed `hostname`. The output for `gw1`, the first jump host, has its own `proxyjump` line naming `outer`, so she looks up `outer` the same way. A similar line in `gw2`'s output is ignored, because it belongs to a later jump host.

**`ssh -G build02`** shows:

```text
proxycommand ssh -q -J edge -W %h:%p relay
```

This is still an `ssh -W %h:%p <host>` command. The options `-l`, `-p`, `-J`, `-q`, `-v`, `-N`, `-T`, `-x` and `-a` don't change that, and a host after `-J` is a jump host too. Both `relay` and `edge` get looked up.

**`ssh -G build03`** has a `proxycommand` line that runs a program other than `ssh`, so she adds nothing for it.

One group of devices has `sshTransport` set to `builtin`. The built-in SSH client makes every connection there and refuses every `ProxyJump`, even a listed one, so on those devices alone she skips the `proxyjump` lines.

Each hostname she collected, or a wildcard that covers it, goes into the allowlist that applies on the device, after she confirms that users may run sessions on those machines. Users then quit and reopen Claude Desktop.